**Q: Experienced with MCP but never used `context` on completion requests. What is it for, and what shape does it take?**

In the Model Context Protocol (MCP) schema version 2026-07-28, `context` is an optional parameter of `completion/complete` that supplies additional context for completions. It has a single field, `arguments`, which is itself optional. That field is a map from string keys to string values, and it holds variables in a URI template or prompt that were previously resolved.

```ts
context?: { arguments?: { [key: string]: string } }
```

For example, `{"arguments": {"language": "python"}}` tells the server that `language` has already been settled as `python`. Every value in the map must be a string. A request without `context` is valid as long as `_meta`, `ref` and `argument` are present.